A brand designer adds a web-hosted font and a linked banner image to a layout that Claude made. Neither appears in the app, yet both show when he opens the exported HTML file in his browser. That difference is expected with Design and Slides in Claude Desktop on third-party (3P). Designs and decks don't load images, fonts, or scripts from the web inside Claude Desktop, while their exported HTML files can when someone opens them in a browser.

Links follow separate rules. In Claude Desktop 18.57950.0 or later, links in designs and decks open in the user's web browser. In 20.10192.0 or later, a link to another of the user's designs or decks opens in Claude Desktop instead, so a link from his layout to his style deck stays in the app.